A build engineer named Tobias has two release checklists available in Claude Code. He wrote one himself in his project's `.claude/skills/` folder, and the other appeared after he enabled it on claude.ai. He assumes that Claude Code treats them identically, since both are skills, meaning instructions that Claude loads when they are used.

Their origin makes them different. The second is a synced skill: Claude Code downloads it from his claude.ai account instead of reading a file that he wrote on the machine where the session runs. For that reason, Claude Code applies rules to synced skills that don't apply to skills stored in local skills locations. One example is that a local skill wins when both share a name in the terminal. Tobias can check which kind he has by running `/skills`, where downloaded skills appear under `claude.ai sync`.